Enterprise Frontier Safeguards (EFS, in beta) lets a company link an internal organization, used by its staff for Claude, to the organization that carries its customers' traffic. That link can rule out some access levels in the Cyber Verification Program, and it can't be undone. A company that plans to apply for one of those levels should ask its Anthropic account team before linking.